Before writing any code for a birdwatching trip advisor, a developer sketches a diagram with boxes for "receive query from model", "call search engine" and "send results back". She asks who is responsible for each box.

With the web search tool on the Claude API, her application handles none of them. Once a Messages API request to a supported model such as Claude Opus 5.6 (`claude-opus-5-6`) includes the tool, the work goes in three steps. First, Claude judges from the prompt when a search is needed. Next, the API carries out the searches and hands the results to Claude. That exchange may happen several times inside one request, for instance once for recent sightings and again for reserve opening hours. Last, Claude ends its turn with a final response that cites its sources. The diagram shrinks to one request that includes this entry:

```json
{"type": "web_search_20250305", "name": "web_search"}
```